**I coordinate curriculum for a K-12 district, and a colleague told me that Claude for Teachers only connects to academic standards in a handful of big states. We're in a small one. Is she right?**

She is mistaken. According to Anthropic, Claude for Teachers has a direct connection to academic standards in all 50 U.S. states, so a small state is covered along with the large ones. That standards connection is one of the premium Claude capabilities included in the product. Another is a set of teaching skills that Anthropic describes as grounded in learning science. Both come as part of Claude for Teachers, the Enterprise offering that Anthropic makes available to U.S. K-12 schools and districts.